Deciding which sensitivity labels are off limits for the Claude add-ins for Microsoft 365 is possible for organizations that use Microsoft Purview, as Anthropic stated on December 16, 2026 among its Claude Enterprise security controls. Encrypting the add-ins' data is another option for security teams on Enterprise plans, and the method Anthropic named for it is customer-managed keys.